**Requests refused by a low spend cap in Claude for Government**

A spending limit placed on a Claude for Government organization by a tenant administrator can be so low that it does not cover even one request. In that state, users on a self-managed tier have each request refused. There are two remedies, lifting the cap higher or clearing it, and both belong solely to a tenant administrator. Organization owners see the problem on the Readiness page as the unfinished check **Raise the organization's spend cap**.